Verification access is what the Verification Portal's setup grants Anthropic in a cloud account that you link. On Google Cloud, it's read-only access to the project's basic details and its IAM policy. On Microsoft Azure, it's the Reader role on the subscription. Reader can view the subscription's resources and settings, and it also reaches some data, such as logs.